A bookstore chain's developer pastes rotation commands into a terminal, but the deployment that links Claude to the stock catalog is called `shelf-link`, not the name in those commands. Certificate authority (CA) replacement steps for a Claude Enterprise MCP tunnel follow a few conventions unless a step says otherwise.

On Helm, commands use `values.yaml` and the name `mcp-tunnel`. An install with another name uses that name in place of `mcp-tunnel` in each step and command, including those on linked pages. For the bookstore, a rollout check becomes:

```bash
kubectl -n shelf-link rollout status deployment/shelf-link
```

On Docker Compose, commands run in the install's deployment directory. Teams on Argo CD or `kubectl apply`, Kustomize included, follow the Helm instructions wherever their tool has none of its own.